**How to get more than 128K tokens in one Claude Opus 4.8 response**

An archivist has scanned pages of a town's council minutes and wants one continuous transcript of about 100,000 words. Claude Opus 4.8 takes images and text as input and returns text, so the formats fit. The length needs planning.

1. **Convert words to tokens.** On the current tokenizer, which arrived with Claude Opus 4.7, 1M tokens is roughly 555k words (2.5M Unicode characters). At that ratio, 100,000 words is about 180K tokens. The ratio for earlier models, about 750k words per 1M tokens, would give a misleadingly low 133K.

2. **Compare the result with both output limits.** A synchronous Messages API call to Claude Opus 4.8 returns at most 128K tokens, which is too few. The Message Batches API raises the ceiling to 300K tokens.

3. **Opt in to the beta.** The higher limit is a beta feature, and it applies only to batch requests that carry the `output-300k-2026-03-24` beta header.

4. **Check that the input fits.** The scans and instructions have to stay within the 1M-token context window.

5. **Apply the discount to the estimate.** Batch requests are 50% off on both input and output.

6. **Recheck the model before swapping it.** Nine models are listed for 300k batch output:
   - Opus: Claude Opus 5.5, Claude Opus 5, Claude Opus 4.8, Claude Opus 4.7 and Claude Opus 4.6
   - Sonnet: Claude Sonnet 5.5, Claude Sonnet 5 and Claude Sonnet 4.6
   - Haiku: Claude Haiku 5.5

   Claude Opus 5.6, Claude Sonnet 5.6 and Claude Fable 5.2 do not appear on that list.